A warehouse assistant has a quick stock lookup and a slow demand forecast. One day the lookup throws an exception, the loop crashes, and resending the saved chat returns an `unexpected tool_use_id` error.

With async tools on the Claude Messages API, the slow forecast is answered first with a running result and later with a late result. If an error ends the loop, the program loses Claude's response and any late results it was about to send. The calls behind those results stay `running`, and sending the conversation again can then produce that error.

Catch the error and answer the call with a `failed` result, as in this Python shape, where `call` is the `tool_use` block:

```python
{
    "type": "tool_result",
    "tool_use_id": call.id,
    "content": "Stock lookup for aisle 12 failed.",
    "status": "failed",
}
```

Use the same approach when a slow tool can't start.